In an event-planning app, users often connect their calendar account only after chatting for a while, and the current workaround is to end the chat and open a fresh one with the new integration attached. The MCP connector (beta), which connects the Messages API to remote Model Context Protocol servers, has a way to bring in a server while the conversation is under way.

It takes one additional beta. Send `inline-tools-2026-09-15` alongside the MCP beta header used for pinned tool lists, the fixed copies of a server's tools. That header is either `mcp-client-2026-09-15` or `mcp-client-2026-11-21`, and only one of them, accepted by the platform, belongs in the request. Names in the `anthropic-beta` header are comma-separated:

```
anthropic-beta: mcp-client-2026-09-15,inline-tools-2026-09-15
```

With both betas on, the app can add the calendar's MCP server partway through the existing conversation.